`sudo cat data/ca.crt` feeds the certificate authority (CA) certificate to `openssl` in the Docker Compose fingerprint command for a Claude Enterprise MCP tunnel:

```bash
sudo cat data/ca.crt | openssl x509 -noout -fingerprint -sha256 | cut -d= -f2 | tr -d : | tr A-F a-f
```

Run it in the install's deployment directory. If you added hosts, run it on the first host. The output is the CA fingerprint, 64 hexadecimal characters. This command is for release 3.0.0 or later and isn't the one to use when the install has your own server certificate.